**Q: We're on a Team plan and a new line called "Chat and Cowork unified" appeared in our usage reports. Is this an extra charge?**

No. That line belongs to the new unified Claude experience, which brings chat and Cowork together in one conversation on web, desktop, and mobile. Once a member has access to it, their chat and Cowork usage is reported under Chat and Cowork unified instead of under Chat or under Cowork. It works like a new folder for the same work. Only the place where the usage is filed changes, and moving usage to this line doesn't alter how it is counted or how it is billed.